Clarity and efficiency are the two qualities to look for when an Agent Skill runs on the balanced member of the Claude model lineup, which is Claude Sonnet. The check exists because Skills act as additions to models, so a Skill's effectiveness varies with the model beneath it. A developer trying a report-generation Skill on Sonnet, for example, would ask whether the Skill is both clear and efficient on that model.